Something has to stand in for a private MCP server while a tunnel is being tested, and the MCP tunnels quickstart on Claude Platform (research preview) uses a small Python container for the job. At startup it runs `pip install --quiet mcp` and then `python hello_server.py`. The script reaches the container as a read-only mount at `/app/hello_server.py`, and the image underneath is `python:3.13-slim`. In the Compose file, this sample service is called `hello-mcp`.